**Q: When did Claude get the ability to take edit requests directly inside an artifact, and who got it?**

Anthropic's Claude changelog announced it on November 30, 2026, in an entry titled "Ask Claude from inside an artifact, now in beta." The entry said users could now ask Claude for changes without leaving an artifact. It was filed under the Claude product, the Artifacts feature, and the Individual account type.

Access was limited at announcement. The feature was a beta, and it was rolling out to some Pro, Max, and Ultra accounts, so having one of those plans did not by itself guarantee that an account had it.